**Which `tool_use_id` gets the real outcome, the `wait` call's or the original call's? A Python example would help.**

The original call's. With async tools on the Claude API, you answer the custom call `toolu_01` at once with a running result, and Claude can then call `wait` (`toolu_02`) with empty input. When the work finishes, one `user` message answers `wait` and carries the late result for `toolu_01`, which needs no `status`. Use the latest Python SDK version:

```python
client = anthropic.Anthropic()

run_tests = {
    "name": "run_tests",
    "description": "Run the test suite of one package. A run takes minutes.",
    "input_schema": {
        "type": "object",
        "properties": {"package": {"type": "string"}},
        "required": ["package"],
    },
}

response = client.messages.create(
    model="claude-opus-5-6",
    max_tokens=1024,
    tools=[run_tests, {"type": "wait_20261101", "name": "wait"}],
    messages=[
        {"role": "user",
         "content": "Run the tests of the api package and tell me what failed."},
        {"role": "assistant", "content": [
            {"type": "tool_use", "id": "toolu_01", "name": "run_tests",
             "input": {"package": "api"}},
        ]},
        {"role": "user", "content": [
            {"type": "tool_result", "tool_use_id": "toolu_01",
             "content": "Started job 12. The tests are still running.",
             "status": "running"},
        ]},
        {"role": "assistant", "content": [
            {"type": "text", "text": "The tests are running."},
            {"type": "tool_use", "id": "toolu_02", "name": "wait", "input": {}},
        ]},
        {"role": "user", "content": [
            {"type": "tool_result", "tool_use_id": "toolu_02",
             "content": "A result arrived."},
            {"type": "tool_result", "tool_use_id": "toolu_01",
             "content": "227 passed, 1 failed: test_login"},
        ]},
    ],
)
```